`user.define_outcome` is the event that should kick off a Claude Managed Agents (beta) session whose job is one deliverable, such as an artifact, a report, a PR or a dataset. It takes the place of `user.message` as the opening event. The event states the task and a rubric of criteria, and the harness then iterates, grades and revises toward that rubric. When generating client code for such a session, draft a starter rubric from the task description and mark it for the user to tune.